**Q: Tried to create a Claude API service account and got a 409. Also, can I call it "CI Deploy Bot"?**

The 409 means that the name is already taken. On Create Service Account (`POST /v1/organizations/service_accounts`), the required `name` body parameter must be unique within the organization, and a duplicate returns HTTP 409.

"CI Deploy Bot" does not fit the format either. The `name` is a slug identifier built from lowercase letters, digits and hyphens, with a length of 1 to 255 characters, so capitals and spaces are out. A valid version looks like this:

```json
{
  "name": "ci-deploy-bot"
}
```

If you want readable wording attached to the account, put it in the optional free-text `description` parameter.